Whether one engineer or fifty colleagues consumed the tokens, a usage-based Claude Enterprise organization pays for them as a single combined total at API rates. No member has a personal quota of tokens included with their access. This follows from how the current Enterprise seat is defined: it covers platform access, comes without a per-person token allowance, and leaves all usage to be charged across the organization on top of the seat fee.